**Timeline: What the Claude GSA Discount Offered at Announcement and What Was Promised for Later**

Anthropic's agreement with the General Services Administration (GSA) was announced with some parts already in effect and others still to come. The timeline below reflects what Anthropic said on October 27, 2026.

**October 27, 2026: the discount begins.** On the day of the announcement, government agencies got 40% off Claude Enterprise, Claude for Government, and the Claude API under the new GSA agreement. At that point the reduced price applied to one purchasing route, which was buying directly from Anthropic.

**"In the coming weeks": implementation help.** Anthropic said that a program to help agencies implement Claude would follow. The company gave the timing in weeks, counted from the announcement, which made this the nearer of the two promised additions.

**"In the coming months": cloud providers.** Anthropic said that the 40% discount would also apply when agencies buy Claude through cloud providers. This second purchasing route was described on a scale of months, so it was not covered on the announcement date.

| Item | Status on October 27, 2026 |
|---|---|
| 40% off when buying directly from Anthropic | In effect |
| Program to help agencies implement Claude | To follow in the coming weeks |
| 40% off when buying through cloud providers | To apply in the coming months |

The two later entries are Anthropic's statements of what would follow, as made on the announcement date.